**Is there an MSCI integration for Claude, and where would I find it?**

Yes. It is called the MSCI Connector, and it is listed in the Claude marketplace at claude.com/marketplace/plugins/msci. The listing carries the tagline "Data you can build on" and offers an "Add to Claude" link, which opens in a new tab. On that page MSCI describes the connector as giving entitlement-based access to its proprietary data and analytics, and it names the 24 tools that the connector provides, among them `calculate_metrics` and `fetch_index_data`.